Before Claude can reach data in a connected application in Claude Enterprise, three separate conditions have to hold at once: the connector is available in the organization, the role of the member's group includes it, and the member has connected their own account. If any single condition fails, Claude has no access to that connector's data, even when the other two are met. These checkpoints are known as the organization gate, the role gate and the member gate.